The owner of a dental practice pays for Google Ads and would like Claude to look over her campaigns. One thing holds her back. She worries that an assistant with access to the account could alter a budget or a campaign while she is only asking a question.

The PaidSync plugin, which connects Claude to a user's own Google Ads, Meta, LinkedIn, TikTok, Microsoft Advertising and other ad accounts, addresses this point. Its Claude marketplace page states: "Claude is instructed to change an account only after your yes." The rule is an instruction to Claude, and it makes the user's approval the condition for any change. For the practice owner, this means Claude is told to wait until she has said yes before it modifies her Google Ads account.